Claude Managed Agents (beta) offers an MCP connector for attaching Model Context Protocol (MCP) servers to an agent, and that connector dials out from Anthropic's infrastructure. The connection does not start inside your network or your self-hosted sandbox. Any server used this way therefore has to publish an HTTP endpoint that Anthropic is able to reach. Two routes satisfy the requirement: the endpoint can be reachable directly, or it can be reached through an MCP tunnel.